The analyze-submissions skill belongs to Form Creator, a plugin that connects Claude to a user's Jotform forms. It answers questions about what people answered on a form. Its description lists counts, averages, ratings, trends, common themes or a summary as examples, and it states that this includes this week's responses.